**Q: I'm taking the Zoom plugin's sample chatbot to production. I can copy my local `.env` over untouched, correct?**

No. The chatbot setup example in the Zoom plugin, a partner-built plugin in Anthropic's knowledge-work-plugins repository, shows a separate production `.env` for a Zoom Team Chat bot. It calls for a production client ID, client secret and verification token, marks the Bot JID (the bot's `@xmpp.zoom.us` identifier) as the production one, and adds `NODE_ENV=production`, which the local file lacks:

```bash
# Production .env
ZOOM_CLIENT_ID=your_production_client_id
ZOOM_CLIENT_SECRET=your_production_client_secret
ZOOM_BOT_JID=v1abc123xyz@xmpp.zoom.us  # Production Bot JID
ZOOM_VERIFICATION_TOKEN=your_production_token
ZOOM_ACCOUNT_ID=your_account_id

PORT=4000
NODE_ENV=production
```

Two lines look the same in both files: `PORT=4000` and the `ZOOM_ACCOUNT_ID=your_account_id` placeholder. In total the production file sets seven variables.